**Does a resumed subagent get a fresh tool list and a cold cache?**

When Claude resumes a subagent in Claude Code by messaging it with the `SendMessage` tool, the resumed run keeps the tool set from where the subagent first ran. The tools it has are therefore tied to that original launch.

On caching, the resumed run can keep reading the prompt cache that the original run warmed, meaning the cached prompt content from its earlier requests. This differs from invoking the subagent again, which creates a new instance instead of continuing the earlier one.